**Finding out who started a session**

Priya maintains an internal package registry. Requests now arrive from Claude Code cloud sessions running on her company's own servers, and she wants to know which person or service set each one in motion.

Those sessions run in a Claude Code self-hosted environment (public beta on Team and Enterprise plans). Each one receives a signed JWT in `CLAUDE_CODE_SESSION_ACCESS_TOKEN`, and its `act` claim answers her question. The claim records the whole delegation path: the user or service identity that created the session, down to the environment whose secret admitted the runner, and then the identity that created that secret.

The creator is the outermost actor, so Priya doesn't need to walk the nesting. After her registry verifies the token, `act.sub` names the creator directly. With Node.js and `jose`, where `payload` comes from `jwtVerify`:

```typescript
const act = payload.act as { email?: string; sub?: string };
const creatorSub = act?.sub;
```